**From hiring request to job post in the job-post-builder skill**

Anthropic's Small Business plugin, kept in the GitHub repository anthropics/knowledge-work-plugins, includes a skill called job-post-builder. Its reference worked example follows a made-up hire, a Senior Product Manager for a payments team, to show the output the skill is expected to produce. That output is a hiring packet of three Word documents: a job post, an interview guide and an offer letter.

Work begins in Phase 1, where the example has Claude read the user's request and pull out nine fields: role title, team or function, key responsibilities, must-haves, nice-to-haves, location, compensation, interview process and offer delivery method. In the sample, "5+ years PM experience" is recorded as a must-have and "Fintech or payments background" as a nice-to-have.

Claude then confirms these details and asks exactly one question before it starts. The question is whether the user has an existing job description or offer letter template to use as the starting point, or whether Claude should build from scratch.

The job post, `Senior-PM-Job-Post.docx`, follows the structure in `job-post-structure.md` and targets 500–650 words across seven sections. An opening hook explains why the role exists now. About the company runs 3–4 sentences, with content that Claude asks for or infers from context. About the role describes what success looks like 12 months in. What you'll do has 5–6 bullets, each led by an action verb. What we're looking for separates required qualifications from preferred ones. Compensation gives the pay, which in the sample is USD 160,000–USD 185,000 base salary. How to apply closes the post in one sentence.